**Q: I've done deal sourcing for years. Does the Grasp connector for Claude only produce company lists, leaving the analysis to other tools?**

No, list building is only one part of it. Grasp's Claude marketplace listing says the connector runs deal research end to end, and it names five kinds of work. You can build target, buyer and transaction lists, then refine those lists with structured research. Grasp also lets you analyse financials and ownership, query and export data tables (which the listing describes as exhaustive), and pull company profiles or decision-maker contacts. So by the listing's account, financial and ownership analysis is covered within Claude alongside the lists themselves.